# Troubleshooting: a Claude Code tool call never becomes an MCP task

**Symptom.** You expected a long tool call to run as an MCP task, a job that the MCP server carries out itself, but none starts. These checks cover sessions outside the cloud, and all of them must pass.

**Check the server.** It must support tasks, be connected on protocol revision 2026-07-28, and be of the HTTP, stdio or claude.ai connector kind.

**Check the session type.** Anthropic turns MCP tasks on per kind of session. Terminal CLI sessions, Agent SDK sessions and GitHub Actions runs have them from v2.1.304. The VS Code extension and local desktop app sessions have their own requirements.

**Check feature-flag fetching.** Where it is off, as on Amazon Bedrock or with telemetry disabled, only an interactive terminal session on v2.1.317 or later qualifies.

**Check the caller.** Calls from the main conversation are eligible. A subagent's call is eligible only on v2.1.331 or later, when the subagent isn't a fork, the main conversation started it, and the session is an interactive terminal one that fetches feature flags. A server defined in the subagent's own file is excluded.

**Check non-interactive settings.** A session that isn't interactive must be an Agent SDK session or a `claude -p` run reading `--input-format stream-json`, with these values:

| Variable | Requirement |
| - | - |
| `CLAUDE_AUTO_BACKGROUND_TASKS` | `1` |
| `CLAUDE_CODE_DISABLE_MCP_TASK_BACKGROUND` | not `1` |
| `CLAUDE_CODE_MCP_AUTO_BACKGROUND_MS` | not `0` |

Such a session also has to keep its input open until the task ends, or it won't get the result.

**If everything passes.** The decision still belongs to the server, which may decline to start a task for a given call.